**Different requests, different points on the frontier**

An application doesn't need one setting for all its traffic. Claude Platform lets a developer pick the model, effort level and architecture request by request, so a workload can be placed almost anywhere on the cost-to-intelligence frontier. Each such move buys intelligence with cost or the reverse. Model choice, effort and multimodel architectures, together with output caps, session budgets and an elapsed-time clock, are known as tradeoffs for that reason.